**Q: If some of our measurements don't need blinding, we can just skip the topic in the protocol, right? We're following the NIH-FDA clinical trial protocol template.**

Skipping it would not follow the template. Section 6.3 says that if blinding is considered unnecessary to reduce bias for some or all observations, this should be explained. It offers two examples: a random-zero sphygmomanometer eliminates possible observer bias in reading blood pressure, and Holter tapes are often read by automated systems that are presumably immune to observer bias. A different case is blinding that is desirable but not feasible, and there the reasons and implications should be discussed. The template is distributed with the clinical-trial-protocol skill in Anthropic's anthropics/healthcare GitHub repository.